A developer adding Claude account login to a language-learning site reads the published configuration and sees two token-signing algorithms and two kinds of user identifier. He starts writing branches to handle every combination.

Most of that code is unnecessary. The discovery document for signing in with Claude (in beta) lists two values in each field, but a given app sees less than the full list.

`id_token_signing_alg_values_supported` names `ES256` and `RS256`, yet each app uses one of them. ID tokens, which identify the person who signed in, use ES256 unless the app is switched to RS256 in the Claude Console. The site should accept only the algorithm that it is set to, except during a switch.

`subject_types_supported` names `public` and `pairwise`, but the `sub` that an app receives is always pairwise. The language site can drop its branch for public subjects.